Smart reports, in-app surveys, and pooled group budgets were presented by Anthropic in October 2026 as ways to expand the work that Claude unlocks to every team in a Claude Enterprise organization. Each feature has its own role. Smart reports show what that work is and where it is happening. In-app surveys capture members' feedback about how Claude enables them to do new work. Pooled group budgets let admins set one shared budget per team.